# Incident review: a model upgrade to Claude Opus 5.6 that returned 400 errors

**Summary.** A tutoring application built on the Claude API's Python SDK switched its model from Claude Opus 4.6 to Claude Opus 5.6. Requests failed at once, and after the first fix a panel that shows students Claude's reasoning was blank.

**First failure.** The requests still carried extended thinking, the mode with a fixed token budget:

```python
thinking={"type": "enabled", "budget_tokens": 10000},
```

Claude Opus 4.6 had accepted this, as a deprecated setting. Claude 4.7 and later models, Claude Opus 5.6 among them, respond to `"enabled"` with a 400 error.

**First fix.** The team dropped the budget, changed the type, and expressed depth through effort in the arguments to `client.messages.create`:

```python
thinking={"type": "adaptive"},
output_config={"effort": "high"},
```

This is adaptive thinking, in which `output_config.effort` takes over the role that `budget_tokens` played.

**Second failure.** Answers came back, but the reasoning panel had nothing to render. On Claude 4.7 and later models the thinking text is empty by default. It stays empty until the request sets `display` to `"summarized"`, which the team then did.

**Cleanup.** The request's betas still listed `interleaved-thinking-2025-05-14`. Interleaved thinking means thinking between tool calls, and under extended thinking it needed a beta and worked only on certain models. Adaptive thinking includes it with no beta, so the entry was deleted.

**Follow-up actions.**

- Convert requests to adaptive thinking before pointing them at a Claude 4.7 or later model.
- For any feature that shows thinking text to users, set `display` as part of the same change.